**Promising a school district twelve months of service**

A small company sells an essay-feedback tool that calls Claude Sonnet 5 through the Claude API. A district asks whether the tool can run on the same model for the school year ending in early June 2027, and the developer has only been guessing at how long models last.

The lifecycle status answers this. Claude Sonnet 5 is marked Active (legacy): still usable, though Claude Sonnet 5.6 is now the current Sonnet model. It was released on June 30, 2026, and its retirement will come no sooner than June 30, 2027.

A school year that ends in early June 2027 falls inside that window. The date is the earliest possible retirement, not an announced shutdown day, so any commitment reaching past June 30, 2027 should allow for a move to Claude Sonnet 5.6.